**I copied `claude-fable-5` out of my Claude API config into our Amazon Bedrock setup. A reviewer flagged it as wrong. Why?**

Amazon Bedrock names Claude Fable 5 with a prefix, so the bare ID is not the one to use there. Two Bedrock forms exist:

| Platform | Claude Fable 5 model ID |
| :---- | :---- |
| Amazon Bedrock | `anthropic.claude-fable-5` |
| Amazon Bedrock (bedrock-runtime) | `global.anthropic.claude-fable-5` |

The unprefixed `claude-fable-5` is correct on the Claude API, Microsoft Foundry, Claude Platform on AWS, and Claude Models on Google Cloud, in both its Google managed and Anthropic managed forms. Watch the two AWS offerings in particular: Claude Platform on AWS takes `claude-fable-5`, while Amazon Bedrock takes one of the prefixed IDs. Check which Bedrock variant your setup calls, then pick the matching row.